Lena runs a small data team and wants a shortcut of her own available the moment Claude Code opens, along with a number she saved last time. She isn't sure where such setup code belongs.

In a Claude Code mod, that place is the `session.start` hook. It runs before her first prompt, and it runs again after a reload. There she can add a slash command with `$.command.register`, read saved state, and pass the event on with `next(e)`:

```javascript
let count = 0

export function register(on) {
  on('session.start', async ($, e, next) => {
    await $.command.register({ name: 'hello-tabs', description: 'Open the hello-tabs pane' })
    const saved = await $.store.get('count')
    if (typeof saved === 'number') count = saved
    return next(e)
  })
}
```

After this runs, `/hello-tabs` exists at the prompt, and `count` holds the value an earlier session saved in `$.store`, the mod's persistent key-value store, if there is one.